Five string settings make up the sample configuration for a Windows Zoom Meeting SDK app. `sdk_jwt` holds a truncated example JWT, `meeting_number` is `"1234567890"`, `passcode` is `"abc123"`, `video_source` names the file `"Big_Buck_Bunny_720_10s_1MB.mp4"`, and `zak` is the empty string `""`. These values are illustrations only. Together the five keys form the config.json format documented in the Meeting SDK Windows reference of the partner-built Zoom plugin in Anthropic's knowledge-work-plugins repository.